**On one machine Claude Code's /terminal-setup says it couldn't read my Zed keymap, and on another it complains about a symbolic link. Same problem?**

They have different causes. `Couldn't read your Zed keymap, so it was left unchanged.` appears when Claude Code was unable to read `keymap.json` at all; file permissions are one example of a cause. `Your Zed keymap is a symbolic link, so it was left unchanged.` appears when `keymap.json` is a link pointing to another file. Either way `/terminal-setup` made no change to the keymap, and the message includes the keymap's path plus a keybinding block. Copy that block into the top-level array of `keymap.json` yourself to add the binding.